Even the federated token with full Admin API access on Claude Platform, covering members, invites, workspaces, and API keys, is barred from a few requests. It cannot create or modify a Workload Identity Federation rule unless that rule's scope is `workspace:developer` or `workspace:inference`. Updating an issuer is also off limits when the issuer backs a rule of some other scope. These limits belong to `org:admin`, a scope that requires the rule's target service account to have `organization_role=admin`.